Rewording one line of a Claude app's prompt risks an effect too small for the eval to detect, leaving the keep-or-revert call to chance. A stronger move during eval hill-climbing is to rewrite whatever passage causes the failure, or to supply the rule or capability the app lacks. That need not mean a long diff, because only the effect counts. Switching the `effort` setting, adding a tool or stating a single absent fact can be enough. This approach is called fixing the behavior at its root.